**A fuller Claude Code policy example for organizations with the HIPAA configuration**

Once the HIPAA configuration is applied to an organization, its administrator may want a more complete Claude Code `managed-settings.json` to work from, one that includes local data retention, credential protections, a network allowlist, and sandboxing. Such an example is published at https://github.com/anthropics/claude-code/tree/main/examples/settings, the settings examples repository. The two files to open there are `README-hipaa.md` and `settings-hipaa.json`.